Two engineers at different companies drew a similar line around work involving other people when using Claude Code's auto mode, the setting in which a classifier evaluates each action. At Nuro, staff software engineer Kai Zhou returns to interactive mode when work touches other teams, for instance when Claude Code reviews a Pull Request on his behalf. Anthropic's August 2026 article on auto mode in production compared this with the adjustment of Garner Health's Evan Magnussen, who blocked auto-approval of communications and explained, "I personally don't like Claude to just act on my behalf when I'm communicating with another person."